The same line of code works in one environment and fails in another. A developer of a slide-deck outline generator adds `speed: "fast"` for Claude Opus 5.5. It succeeds on the Claude API, but the copy that calls a `claude-opus-5-5` deployment on Microsoft Foundry returns an error.

The parameter requests fast mode, which gives up to 2.5x higher output tokens per second at premium pricing, and Claude Opus 5.5 does support it. On Microsoft Foundry, though, the deployment sets the speed. A deployment returns an error for a `speed` value that it does not support, even when the underlying model supports that speed. A `claude-opus-5-5` deployment therefore rejects `"fast"`.

The fix has two parts. Send the requests to a deployment of `claude-opus-5-5-fast`, the fast mode model ID, and leave `speed` out of the request.